**When an agent needs to reason partway through its tool use**

Some tasks involve several tool calls with a decision in the middle, such as checking stock and then choosing what to look up next. A Claude agent can reason at those in-between points rather than only at the start. Anthropic's demonstration is a small agent for inventory work, and the Claude Platform feature that it relies on is thinking.